A manual agentic loop is Claude API client code that sends each request, reads the `tool_use` blocks in the response and calls the tool functions itself. Because your code makes the call, it can ask a person for approval inline, right before invoking a destructive function, and this is the preferred design for human approval. Applications that already use the SDK tool runner (beta) gate differently in each language. In C#, the check goes inside `Run` and returns a "user declined" result; in Go, it goes inside the tool's handler.